"AI Fluency for pK–12 educators," a Claude Academy course created in partnership with Teach For America, is copyright 2026 Anthropic and is released under the CC BY-NC-SA 4.0 license. Its base content includes the AI Fluency Framework Practical Summary Document, written by Rick Dakan at Ringling College of Art and Design and Joseph Feller at University College Cork, along with related working documents and research notes.